**Q:** I'm designing a table to hold Claude Enterprise cost rows grouped by project and tag. What does one row look like, and where does the tag value sit?

**A:** Rows come in the `data` list of the Usage and Cost Analytics API response (project and project tag reports are in beta). Each row has:

- `starting_at` and `ending_at`
- `group`, which includes `claude_project_id` and the tag value at `tags.claude_project.<tag key>`, such as `"cost_code": "CC-4410"`
- `cost`, with `currency`, `amount`, `list_amount` and `requests`

Both amounts are decimal strings in cents. Some usage has no project or no tag value, so read the tag defensively in Python, where `row` is one item from `client.beta.organization.analytics.cost.list`:

```python
cost_code = (row.group.tags or {}).get("claude_project", {}).get("cost_code")
```